On Amazon Bedrock (bedrock-runtime), the otherwise retired Sonnet model exempt from retirement is Claude Sonnet 4.5; on Claude Models on Google Cloud (Google managed), it is Claude Sonnet 4. Message Batches API pricing gives these two models the same entry: every million input tokens is listed at $1.50 and every million output tokens at $7.50.